Several private MCP servers can sit behind one MCP tunnel on Claude Platform (research preview), since each of them, called an upstream MCP server, gets its own subdomain beneath your tunnel domain. Something has to match an incoming hostname to the right server, and something has to check that the server's IP lies inside an allowed range. Both duties belong to the proxy, the routing component that Anthropic supplies and that you run in your network.